"Would you like to: 1) View decision letter, 2) Start new PA review, 3) Exit" is the last question put to the user in a run of Anthropic's Prior Authorization Review Skill, where PA stands for prior authorization. Just before it, a summary reports the turnaround time, the review type and the confidence level. Two files exist by that point, the provider letter at `outputs/notification_letter.txt` or `.pdf` and the record `waypoints/decision.json`, both generated by the Decision & Notification subskill.